Kwame is adding a member lookup to the MCP server his choir's admin team uses. The lookup only reads data, and he wants its definition to say so.

The complete example in the Node/TypeScript guide of Anthropic's mcp-builder skill, which covers projects already on v1 of `@modelcontextprotocol/sdk`, shows how. `server.registerTool` takes the tool name, an object with `title`, `description`, `inputSchema` and `annotations`, and a handler. The guide says to use `registerTool` rather than the deprecated `server.tool()`. Annotations are hints about the tool's behaviour, and the example's search tool sets `readOnlyHint`, `idempotentHint` and `openWorldHint` to `true` and `destructiveHint` to `false`.

```typescript
server.registerTool(
  "example_search_users",
  {
    title: "Search Example Users",
    description: `[Full description as shown above]`,
    inputSchema: UserSearchInputSchema,
    annotations: {
      readOnlyHint: true,
      destructiveHint: false,
      idempotentHint: true,
      openWorldHint: true
    }
  },
  async (params: UserSearchInput) => {
    // Implementation as shown above
  }
);
```

`UserSearchInputSchema` is the example's Zod input schema; Kwame substitutes his own schema, description and handler.